Kwame's gateway vendor has told him that the changes he requested won't ship before mid-February 2027. He administers Claude Desktop on that LLM gateway for a publishing house and wants to spare editors from sessions that stall.

Claude Code's built-in safety check ends on February 16, 2027, and Auto mode then depends on verdicts, the model provider's decisions on each action. When the gateway or provider can't return verdicts by that time, the fallback is to turn off **Allow Auto mode**, whose key is `autoModeEnabled`. Doing so takes Auto mode out of both tabs. Should turns in the Claude tab still fail in **Manual** mode afterwards, Kwame also turns off **Server-side Auto mode checks** (`inferenceGatewayAutoModeServerChecks`). Neither change reaches a user until that person quits and reopens Claude Desktop, so he should tell the editors to do that after each one.